**When the administrator's effort setting seems to be ignored**

Users of Claude Desktop on 3P (third-party) sometimes see an effort level that differs from the managed default. One cause is that the user already picked an effort for the default model, and that pick holds while `alwaysStartWithDefaultModel` is off. Another cause arises only in Code: a `CLAUDE_CODE_EFFORT_LEVEL` environment variable, or an `effortLevel` value in Claude Code's settings, wins. The key being outranked in both cases is `defaultModelEffort`, available since version 2.110.0. The configuration below removes the first cause.

```json
{
  "defaultModelEffort": "medium",
  "alwaysStartWithDefaultModel": true
}
```